A publishing tool produces full-length translations of novels overnight with Claude Opus 5. Long books exceed what one reply can hold, so the developer wrote a loop that requests a chunk, asks for the continuation, and glues the parts together.

The ceiling he keeps meeting is the synchronous Messages API limit, which is 128K output tokens for Claude Opus 5. The Message Batches API offers a higher one. As a beta feature, Claude Opus 5 supports up to 300k output tokens there when the request carries this beta header value:

```
output-300k-2026-03-24
```

Both conditions matter: the job has to run through the Message Batches API, and the beta header has to be sent. For translations that come out between 128K and 300k tokens, he can submit each book as a batch request with `claude-opus-5` and drop the gluing loop.